**Q: My understanding is that Mcp-Method and Mcp-Name are optional hints for proxies, so I can skip them if nothing sits in front of my server. Right?**

No, they are not optional hints. SEP-2243, the Model Context Protocol (MCP) proposal created on 2026-02-04, makes both headers required for compliance with the MCP version in which they are introduced. A client that claims that version over the Streamable HTTP transport has to send them.

The two have different scopes. `Mcp-Method` mirrors the body's `method` and belongs on every POSTed request and notification. `Mcp-Name` mirrors `params.name` or `params.uri` and is needed for `tools/call`, `resources/read` and `prompts/get`. The SEP preserves the design as accepted, so consult the current MCP specification and its changelog for authoritative requirements.